A legal operations specialist is tidying the folders on a colleague's machine and wants to know which files are involved when a case gets wrapped up, so she leaves them in place.

For the matter-close skill in the litigation-legal plugin of Anthropic's claude-for-legal repository, three files matter. All sit under one directory:

```
~/.claude/plugins/config/claude-for-legal/litigation-legal/matters/
```

The skill loads `_log.yaml`, the matter log, to find the row for the matter being closed. It loads `[slug]/matter.md` as a reference, since that file holds the intake context. It loads `[slug]/history.md` as the append target, where the final closing entry is added. The slug is the matter's short identifier and also the name of its folder under `matters/`.